# Worked Edit: Turning an Internal Note Into a Customer Update

The `stakeholder-update` skill, part of Anthropic's product-management plugin in anthropics/knowledge-work-plugins, holds that customers want four things: what is new, what is coming, how it benefits them and how to get started. Consider this invented first draft:

> Closed ticket 482 and refactored the export service. Scheduling ships March 3, hopefully. There might be some delays with big files.

**First problem: internal language.** The ticket number and the refactor have to go, because the skill excludes internal jargon, ticket numbers and technical implementation details. The item should say what the customer can now do, not what was built.

**Second problem: the date.** The team doubts March 3. The skill asks for honest timelines that do not overcommit and prefers "Later this quarter" to a date that might be missed.

**Third problem: the vague warning.** Vagueness is one of four risk communication mistakes that the skill lists; its remedy is to specify what, how long and why. The others are burying important risks in good news, presenting a risk with no mitigation plan, and waiting too long, which turns a planning input into a fire drill. The file problem qualifies for mention only because it affects customers and a resolution plan exists.

The revision uses the four parts of the customer template:

```
What's new:
- Report export — You can now download any report in one step. Use the Export button.

Coming soon:
- Scheduled exports — Later this quarter. Reports will arrive without manual downloads.

Known issues:
- Very large exports time out — Fix in testing. Split the date range for now.

Feedback:
- Reply to this message with requests.
```